Accuracy on a pottery studio's glaze-troubleshooting assistant disappoints its developer, who has one free day and must choose between upgrading the Claude model and cleaning up an aging prompt.

A measured Claude migration tested this in two arms. The harder arm used a heavily dated, extended prompt. There the model upgrade alone barely moved accuracy, while auditing the same prompt recovered more than ten times the gap. The milder arm had only lightly planted cruft and measured a gap of about 2×. The multiple grows with how dated the prompt is, so the age and length of the studio's leftover instructions hint at which arm it resembles. Either way the audit goes first: run the `prompt-audit` procedure, then compare models. These figures come from one migration and should be re-measured on the assistant's own eval.